When filling in the last field of curl's `--aws-sigv4` option for a Managed Agents session update on Claude Platform on AWS, the hostname supplies the answer. The first label of `aws-external-anthropic.$AWS_REGION.api.aws` is repeated at the end of the signing string, giving `aws:amz:$AWS_REGION:aws-external-anthropic`. So for the beta Update Session operation (`POST /v1/sessions/{session_id}`), the service name used in AWS SigV4 request signing is `aws-external-anthropic`.